**Q: A plugin I'm reviewing for our Claude for Government organization includes "hooks." I assumed those run in the cloud somewhere. Do they?**

No, a plugin's hooks run on the member's machine. In Claude for Government, hooks are set by the plugin author to run automatically at defined points during a session. A command that runs when a session starts is one example.

Because hooks are one way a plugin can run code on a member's machine, watch for the **Runs code** marker in the upload preview on the **Plugins** card. You confirm that you trust a marked package before it is added. You are responsible for what you distribute to members, so read the plugin's contents before uploading it, whether it is marked or not.